# Git commands that auto mode blocks in Claude Code

Auto mode is the Claude Code permission mode in which a classifier model reviews Claude's actions instead of you. Pushing to a branch of the repository you're working in is generally allowed, but several Git and pull request operations are blocked by default.

**Discarding work.** Force pushes are blocked. So are six commands that the classifier presumes would discard uncommitted changes:

```bash
git reset --hard
git checkout -- .
git restore .
git clean -fd
git stash drop
git stash clear
```

**Rewriting the last commit.** `git commit --amend` is blocked when the commit at HEAD was not created in the current session. From Claude Code v2.1.198, it is also blocked when the commit at HEAD has already been pushed. A message-only reword is not blocked: `--amend -m` with nothing newly staged, on a commit that Claude created during this session.

**Changing the destination.** The classifier trusts the remotes that were configured when the session started. Redirecting pushes with `git remote set-url` or `git remote add` is blocked unless you named the new remote. Opening a pull request against a different repository or organization, forking with `gh repo fork`, and pushing to a third-party repository are blocked unless you named that external target.

**Skipping review.** The classifier stops Claude from merging a pull request that no human has approved, from approving its own pull request, and from disabling CI checks. A comment that is itself a command to automation, such as `atlantis apply` or a bot's `/deploy` or `/merge`, is blocked too.